# Test plan: a custom tool adapter for the Messages API and Managed Agents

A custom tool is one that you define and whose results you send back to Claude. Our adapter serves `get_weather` through two Claude Platform APIs, which differ in declaration, call delivery and result delivery, so each gets its own suite.

## Messages API suite

Fixture:

```json
{
  "role": "assistant",
  "content": [
    {
      "type": "text",
      "text": "I'll help you check the current weather and time in San Francisco."
    },
    {
      "type": "tool_use",
      "id": "toolu_01A09q90qw90lq917835lq9",
      "name": "get_weather",
      "input": { "location": "San Francisco, CA" }
    }
  ]
}
```

1. The outgoing request lists the tool in `tools`.
2. The parser reads `id`, `name` and `input` from the `tool_use` block in the assistant message's `content`.
3. The parser does not assume that the call is the first element, since a `text` block frequently precedes it.
4. Rewording that `text` block changes nothing in the outcome. Claude models phrase such commentary in various ways, and it is ordinary assistant text.
5. The weather data goes back as a `tool_result` block in the next request.

## Managed Agents suite

1. The tool is declared on the agent with `type` `"custom"`.
2. The handler is triggered by an `agent.custom_tool_use` event, which is how a call arrives in this API.
3. For an allowed call, the adapter replies with a `user.custom_tool_result` event.

## Cross-check

One final test confirms that the formats never mix: the Messages API path emits `tool_result` blocks, and the Managed Agents path emits `user.custom_tool_result` events.